A school bus routing tool needs branching logic: look up each stop, check rider counts, and call a reassignment tool only where a bus is over capacity. The developer assumes she must write an orchestration layer in her backend to get loops and conditions around tool calls.

Programmatic tool calling, one of the Claude API's server-side tools, lets Claude write that logic. Claude composes the tool calls into one script, and the script executes in the code execution container. Whenever it invokes a tool, the container pauses, the call executes, and the result returns to the running code. The script then continues with normal control flow, so looping over stops and testing each count against capacity happen in code.

The individual results do not enter Claude's context. Claude receives only the final output, such as the list of routes that were reassigned, and can explain it to the dispatcher.